A server that reports `not_ready` on its readiness probe while it still serves, shortly after being told to stop, is in its shutdown delay. Self-hosted Claude Managed Agents servers have no such period by default, because the delay starts out as `0s`. To add one, raise `server.shutdown_delay`, which is `CMA_SERVER__SHUTDOWN_DELAY` as an environment variable. The value is a duration such as `30s`, and it can't exceed `5m`.